Priya manages events for a trade association, and every task she hands to Claude Cowork begins the same way: ten minutes of pasting in background, attaching exports and re-explaining how her team works. Cowork runs full tasks across a person's files and tools, and it can be customized once so that each later task starts with her systems connected and her team's process in place.

The customization has three levels. Level 1 is context and tools: connectors link Claude to the systems where her work lives, and Instructions hold her standing rules. Level 2 captures a process: Skills are instruction files for completing a specific task in a repeatable way. Level 3 is bundling and sharing: plugins package skills and connectors so her teammates have what they need to get started.